**Looking in the right log at startup**

Nothing answers on port 8400. A developer at a language school has launched the self-hosted Claude Managed Agents Docker Compose stack to test a homework-feedback agent, has waited several minutes, and keeps rerunning the start command in the hope that it catches.

The server depends on an earlier step. A one-time container named `migrate` creates the database tables, and the server starts only after that container exits with status `0`. When the server never comes up, this container's output is the place to look:

```bash
docker compose logs migrate
```

Because `migrate` runs once and exits, seeing it stopped is normal. What matters is whether it finished with status `0`. Until it does, the server can't start, and no agent or session can be created on it.